**Our business experts know exactly when the agent gets something wrong, but none of them write code. How do we get their feedback into the build?**

Anthropic's forward deployed engineers usually recommend a simple review UI, where subject matter experts (SMEs) can mark errors and give plain-text feedback on the agent's output without touching code. An evaluation harness sits behind that UI. One command runs every test case through the agent, grades the results and reports a score, which lets the team compare each round of feedback with the previous one.

In their playbook, an agent then converts the SME feedback into proposed prompt or skill changes, and an engineer reviews those proposals. Every correction also becomes a new eval case.